**Decision Guide: Does Astronomer Data Agents Fit Your Stack?**

Astronomer Data Agents appears in the Claude plugin marketplace, where its listing calls it a comprehensive data engineering toolkit for Apache Airflow and Astronomer. The questions below match common situations to what that listing states.

**Are you moving from Airflow 2 to Airflow 3?** The plugin provides a guided migration path between those two versions. Automated Ruff linting rules power that path; linting is the automated checking of code against a set of rules.

**Does your team use dbt?** Astronomer Data Agents integrates with dbt for analytics engineering workflows, and Cosmos is the route by which it does so.

**Which warehouse holds your data?** The listing puts the number of supported warehouse backends at 25+. It names Snowflake, BigQuery, and PostgreSQL as members of that group and does not name the others.

**Do you need to know how data moves between tables?** The plugin traces data lineage in two directions: upstream, toward where a table gets its data, and downstream, toward what draws on the table. The tracing includes column-level lineage.

**Do you need to assess a table's condition?** Table profiling is among the plugin's key capabilities, and the listing says that it comes with data quality scoring.

The full listing is at claude.com/marketplace/plugins/astronomer-data-agents.